A QA team has Claude operate a desktop accounting app to test its screens. The agent ran fine on Claude Fable 5. After the model changed to `claude-fable-5-2` on the Claude API, requests began returning 400 errors, while a copy running on Amazon Bedrock was unaffected.

The feature is computer use, and the culprit is the tool version. The agent's `tools` array has an entry of type `computer_20251124`, which Claude Fable 5 accepts when its beta header is sent. Claude Fable 5.2 rejects that type with a 400 error on all platforms apart from Amazon Bedrock, which accounts for the difference between the two deployments.

To fix the Claude API deployment, replace the old entry by declaring the computer use toolset, `computer_toolset_20260801`. The same replacement applies on any other non-Bedrock platform running Claude Fable 5.2.